A team lead at a logistics company, Marcus uses Claude daily and wants his organization's chats removed after a few months of inactivity. He is an ordinary user on the company's Claude Enterprise plan and wonders whether he can arrange this himself.

He cannot. Custom data retention periods, which control how long Claude keeps an Enterprise organization's chats and projects, can be set only by someone who holds the Primary Owner role or the Owner role. Either role is enough. Marcus therefore needs to take his request to a colleague with one of them. That person logs in to the Owner account, chooses a period of 30 days or more, and saves. They should know that data falling outside the new period is deleted permanently as soon as the change is saved.